When Claude Platform Admin API requests that worked earlier in an admin shell start failing with 401, recovery has up to two stages. First, export the token again. If that doesn't help, sign in with the same `ant auth login` command as before and then export. For a profile created with `--admin`, the second stage is:

```bash
ant auth login --profile admin --admin
export ANTHROPIC_AUTH_TOKEN=$(ant auth print-credentials \
  --profile admin --access-token)
```

The refresh is manual because the token stored in `ANTHROPIC_AUTH_TOKEN` is short-lived and isn't renewed there.